**Q: Before importing into Claude's memory, should I just ask my current assistant for a short summary of me?**

A summary isn't the recommended route. The export prompt shown in Claude's import flow asks the other service to list every stored memory and any context learned from past conversations in a single code block, and it says, "Do not summarize, group, or omit any entries." Each entry takes this format:

```
[date saved, if available] - memory content
```

The prompt covers your instructions about how to respond, personal details, projects, goals and recurring topics, tools, languages and frameworks, preferences and corrections, and any other stored context, keeping your words verbatim where possible. It ends by asking the service to confirm whether the set is complete or if entries remain.